**Q: Before I exclude Anthropic's IP ranges from our sign-in frequency policy, what am I giving up, and can I test it?**

The exclusion lifts that Microsoft Entra Conditional Access policy for every request from Anthropic's addresses. That covers all activity of Claude's Microsoft 365 connector for all of your members, not just the one who reported a problem.

With a sign-in frequency policy, the connector's background requests are no longer subject to it, so a connection stays signed in until it expires after 90 days of inactivity. If you prefer that members reconnect periodically, leave the policy as it is.

You can test first: clone the policy in report-only mode to check the effect of the change before you make it.